# Decision guide: which organization and which BAA for HIPAA-ready Claude API access

A company that handles protected health information (PHI) through the Claude API needs HIPAA readiness, which combines a signed Business Associate Agreement (BAA) with a HIPAA-enabled organization. Three questions settle the setup.

**1. Will you also run general-purpose API workloads?**
Enforcement happens at the organization level. If you need HIPAA-ready access and general-purpose access, give each its own organization. Decide this before enabling, because the configuration is permanent and an administrator has no way to disable it afterward.

**2. Has this organization been set up for Enterprise Frontier Safeguards (EFS)?**
EFS is a different data handling arrangement, and its zero data retention form, EFS ZDR, is in beta. It is not HIPAA-eligible and sits outside your BAA, so a workspace that uses EFS must not receive PHI. When your company confirms, in order to get EFS, that an organization doesn't process PHI, Anthropic adds a record of that. While Anthropic has the record, the organization can't enable HIPAA readiness by either path below, and the Claude Console hides its **HIPAA compliance** card. Use a separate organization for the PHI work.

**3. Do Anthropic's standard terms suffice?**

| Your situation | Path |
|---|---|
| Eligible organization that accepts the standard BAA | Enable HIPAA readiness directly in the Claude Console |
| Organization that requires a negotiated BAA | Work with your account team |

On the Console path, plan for a delay at launch: the HIPAA readiness controls can take up to an hour to apply once the agreement is accepted.